**Q: Is accepting the EFS terms done in the Claude Console or in the Verification Portal? Two coworkers told me different things.**

Either can be right. For Enterprise Frontier Safeguards (EFS, beta) on Claude Models on Google Cloud (Anthropic managed), begin on the Programs page of the Claude Console at platform.claude.com/settings/programs. Find the **Enterprise Frontier Safeguards** card and click **Accept terms**.

When that button isn't there, click **Open Verification Portal** on the same page, then click **Accept terms** inside the portal. The portal can ask you to confirm the program requirements before you accept.

Be aware that accepting turns on the Compliance API for your organization and for any other eligible organization linked to your Verification Portal profile.